**Why Claude Code's task-tracking tools may be missing**

If TodoWrite, TaskCreate, TaskGet, TaskUpdate and TaskList are absent from a Claude Code session, the model in use may be the reason. Starting with version 2.1.268, Claude Code limits these task-tracking tools to four model groups: Haiku 4.5, Sonnet 4.0–4.6, Opus 4.0–4.7 and Claude 3.x. Sessions on a model outside that list can turn the tools on with this setting:

```bash
CLAUDE_CODE_ENABLE_TODO_TOOLS=1
```